**The `/clear` session command**

`/clear` starts a new conversation in Claude Code. It is a session command, meaning that it is typed inside Claude Code after the program has started and not at the shell.

```text
/clear
```

The conversation that was open beforehand remains reachable. To go back to it, the user types `/resume`, which continues a previous conversation.